The Claude Enterprise Admin API gives Claude Enterprise admins a way to manage member spend limits and to approve or deny requests for higher limits. Because these actions are exposed through the API, admins can connect their own approval tools to the handling of spend limits and limit requests.